`citations` is an optional field on the `web_fetch_20250910` tool in the Claude Messages API. It holds the citations configuration for documents that the web fetch tool retrieves, and its type is `CitationsConfigParam` or null. Citations are disabled by default, so a tool entry like the one below, which omits the field, has them off.

```json
{"type": "web_fetch_20250910", "name": "web_fetch"}
```